**Q: Our practice profile already has a house style. Does `/demand-draft` just take the tone and deadline from that?**

No. The `demand-draft` skill, part of the litigation-legal plugin in Anthropic's claude-for-legal repository, treats demand-letter tone and terms as case-by-case. Before the pre-draft gate (the checklist run ahead of any drafting), it tells Claude to confirm the posture for the specific matter: tone, response window, marking and signer. Claude is to read the intake's `## Posture` section if there is one and ask the user if there isn't. A posture that intake missed gets captured at this step, and the skill says plainly, "do not fall back to a practice-level default."